`result.result.message.content` is the list of content blocks in a `"succeeded"` result from Claude's Message Batches API. TypeScript code reaches it by iterating over the batch's results with `for await`, confirming the result type, and then looping over the blocks. Blocks whose `type` is `"text"` are printed through `block.text`. The example uses `client`, an `Anthropic` client, and `messageBatch`, the created batch.

```typescript
for await (const result of await client.messages.batches.results(messageBatch.id)) {
  if (result.result.type === "succeeded") {
    for (const block of result.result.message.content) {
      if (block.type === "text") console.log(block.text);
    }
  }
}
```